A streamed Claude API response does not always end with structured output. In the `anthropic` Python SDK 1.x, a final message whose `stop_reason` differs from `"end_turn"` carries none, and that case should raise an error. Only after the check passes does the code read the result, here for a Pydantic class `Order` given to `client.messages.stream()` as `output_format`. The attribute that holds it is `message.parsed_output`.

```python
with client.messages.stream(..., output_format=Order) as stream:
    message = stream.get_final_message()

if message.stop_reason != "end_turn":
    raise RuntimeError(f"Stream ended without an Order: {message.stop_reason}")

order = message.parsed_output
```